A Confluence space key such as ENG is a string, but the v2 REST API identifies spaces by a numeric ID. Finding that number means passing the key in the `keys` parameter of the space list call. Other filters on that call are `labels`, `ids`, a `status` of `current` or `archived`, and a `type` of `global` or `personal`. Anthropic's confluence-api skill (claude-tag-plugins) documents the call as `GET /api/v2/spaces`, so the lookup reads `GET /api/v2/spaces?keys=ENG`.